To slim down requests, the developer of a tabletop game-master bot on Claude Sonnet 5.5 deletes whichever of Claude's earlier reasoning blocks look least useful. Sometimes that is the third of five.

Sonnet 5.5 has preserved thinking, under which the Claude API validates the `thinking` blocks that come back in replayed turns. The blocks kept must be one contiguous window of the original sequence. With blocks numbered 1 to 5:

- Keeping 3, 4, 5 drops from the front and is fine.
- Keeping 1, 2, 3 drops from the back and is fine.
- Keeping 2, 3, 4 drops from both ends and is fine.
- Keeping 1, 2, 4, 5 leaves a gap, so block 4 fails.

Reordering fails too. The bot should trim thinking blocks only from the ends. The migration script `prefix_diff.py` flags violations as `CHAIN-BREAK`.